# Adding a Google Cloud KMS key in the Claude Console, from start to finish

This procedure puts a customer-managed encryption key (CMEK) from Google Cloud KMS to work on Claude Platform. It assumes the key already carries your organization label and grants access to Anthropic's service account. You need the Organization Admin role and the key's full resource name.

**Find the settings.** Open the Data retention page in the Claude Console and look for **Encryption keys**. When that section is missing, choose **Organization** in the dropdown menu at the top of the page.

**Register the key.** Click **Add key** and type a **Display name**. The dialog box may ask for a provider; if so, pick **Google Cloud KMS** and click **Continue**. It then shows an **Organization label**. Compare it with the label on your key, paste the full resource name into **Key resource name**, and click **Add**.

**Test it.** The key now sits in the **Encryption keys** list with a **Verify** control beside it. A passing check shows **Connected**, and a failing one shows **Connection failed**.

**Attach it to a workspace.** This step is permanent: the workspace's key can be neither removed nor swapped afterward, and Anthropic has no way to recover the protected data if the key is deleted.

1. Pick the workspace in the dropdown menu at the top of the Data retention page.
2. Choose the key under **Encryption key**, then click **Save**.
3. Tick the checkbox stating that you have read the CMEK documentation, and click **Confirm**.

The Console responds with **Workspace settings updated.**